`mcp-tunnel-token` and `mcp-tunnel-cert` are changeable Secret names in a manual install of Anthropic's MCP tunnel Helm chart (Claude Platform research preview); the keys inside them are fixed. The token Secret must contain `tunnel-token`, and the server certificate Secret must contain `tls.crt` and `tls.key`. To use other Secret names, change these two values and leave the keys as they are:

```yaml
external:
  tunnelTokenSecretName: mcp-tunnel-token   # must contain key: tunnel-token
  serverCertSecretName: mcp-tunnel-cert     # must contain keys: tls.crt, tls.key
```